## Troubleshooting: memory stores on a self-hosted Managed Agents worker

These entries cover Claude Managed Agents sessions in a self-hosted environment, where `EnvironmentWorker` (Python, TypeScript or Go SDK) downloads attached memory stores into directories under `/mnt/memory/` and syncs them with Anthropic.

**The worker refuses a work item that has a store attached.**
Check whether something already occupies the store's path. The worker expects to create that directory itself at session start, and it declines the work if the path exists. Three situations produce this:

- *Someone created the directory by hand.* Remove it and let the worker manage per-store directories.
- *An earlier worker was killed.* A kill bypasses teardown and leaves the directory behind. Delete the leftover before the next session that attaches the store. Edits inside it that had not been synced are lost.
- *Another session on this host is using the same store.* Both sessions need one path, so simultaneous mounts on a single host are impossible. Don't delete a live session's directory; give each session its own sandbox, and the conflict no longer arises.

**The agent edits memories but the directory never syncs.**
Look for the marker file `.anthropic-memory-store` inside the store directory. When it is missing or altered, the worker stops syncing that directory. Nothing should touch this file.

**Recent edits vanished after a deployment.**
Find out how the old worker was stopped. Cancellation in the middle of a session omits the final sync but still uploads changed files and clears the directories. A kill does neither, which explains both lost edits and stale directories.